# Decision guide: subscription credit or API key for the Claude Agent SDK?

There are two ways to pay for Claude Agent SDK usage. One is the Agent SDK credit, a monthly amount that eligible Pro, Max, Team, and Enterprise users have been able to claim since June 15, 2026. It applies only to Agent SDK usage and refreshes each billing cycle. The other is an API key from Claude Platform, billed pay-as-you-go.

**You are one person trying ideas or automating your own tasks.** The monthly credit fits. It is sized for individual experimentation and automation, and it comes with an eligible subscription once you claim it.

**Your team runs shared automation in production.** Choose Claude Platform with an API key. Pay-as-you-go billing is the predictable option for this kind of workload, and the monthly credit was not sized for it.

**You hope to combine teammates' credits to fund one shared agent.** This is not possible. Every credit belongs to a single account, and each eligible Team or Enterprise user claims their own. Ten colleagues hold ten separate credits, with no way to pool them, transfer them, or share them across the organization. A workload owned by the group points back to an API key.

**You already call the Agent SDK with a Claude Platform API key.** Leave your setup alone. The June 15, 2026 change did not touch API key users, and their pay-as-you-go billing carries on. Do not expect a discount from the credit either, since Claude Platform accounts using an API key do not receive one.